**With two GitHub repos in one Claude Managed Agents session, is the token set once at the top? And where does each repo end up on disk?**

The token goes on the individual entry, and so does the location. In this Python `resources` array for Claude Managed Agents (beta), the frontend repository lands in `/workspace/frontend` and the backend repository in `/workspace/backend`:

```python
resources = [
    {
        "type": "github_repository",
        "url": "https://github.com/org/frontend",
        "mount_path": "/workspace/frontend",
        "authorization_token": "ghp_your_github_token",
    },
    {
        "type": "github_repository",
        "url": "https://github.com/org/backend",
        "mount_path": "/workspace/backend",
        "authorization_token": "ghp_your_github_token",
    },
]
```

Both `github_repository` entries spell out their own `authorization_token`, even though the placeholder value is identical here. The `mount_path` field names the sandbox directory under `/workspace` that the repository is cloned into. Use fine-grained personal access tokens with the minimum permissions needed.